**Worked example: starting an AI sector query with no company names**

Suppose an analyst using the funding-digest skill asks about funding in AI and machine learning without naming any firm. The skill belongs to the partner-built S&P Global plugin in the GitHub repository anthropics/financial-services, and its file `sector-seeds.md` ("Sector Seed Companies Reference") exists for this case. It provides seed companies from which the set of firms to query is bootstrapped.

Claude takes the sixteen AI / Machine Learning seeds: OpenAI, Anthropic, Databricks, Scale AI, Cohere, Hugging Face, Mistral AI, xAI, Perplexity AI, Runway ML, Together AI, Character.ai, Groq, Stability AI, Aleph Alpha and Magic AI.

Four of these brands have different legal entity names in S&P Global. If one returns empty results from the lookup tool `get_info_from_identifiers`, the alias table gives the replacement: Runway ML is Runway AI, Inc. (C_633706980), Together AI is Together Computer, Inc. (C_1860042219), Character.ai is Character Technologies, Inc. (C_1829047235), and xAI is X.AI LLC (C_1863863313).

Three familiar AI names stay out of the seed set. According to the reference, Inflection AI's core team was absorbed by Microsoft in March 2024, and Adept AI was largely absorbed by Amazon in 2024; both have historical rounds but no new activity. DeepMind is an Alphabet subsidiary without independent funding rounds. Adept AI does appear in the alias table, as Adept AI Labs Inc. (C_1780739313), even though it is excluded as a seed.